Rewriting earlier turns of a conversation and resending them along with their thinking blocks makes the Claude API reject the request on certain models. All accounts see this with Claude Opus 5.6, Sonnet 5.6, Fable 5.2 and Mythos 5.2. With preserved thinking, it also affects Claude Haiku 5.5, Sonnet 5.5, Opus 5.5, Fable 5.1 and Mythos 5.1. The response is HTTP 400, and its message reads `Invalid signature in thinking block ... bound to a different conversation`.